Tomasz, a platform administrator, rolled out a Claude Code mod that labels incoming bug reports. The labels arrive without errors, but the counters for stored and reused tokens never move.

When `usage.cache_creation_input_tokens` and `usage.cache_read_input_tokens` both stay at zero on `$.model.complete` calls that the model answered, nothing was cached. He should check four causes:

- The prefix, the start of the request up to the cache breakpoint, is under the model's minimum length. The API doesn't cache it and returns no error.
- A `DISABLE_PROMPT_CACHING` variable applies to the model. Claude Code then removes the breakpoints and sends the text uncached.
- An LLM gateway strips the `cache_control` field, which carries the breakpoint, and still returns success.
- Another mod rewrites the start of the text, so Claude Code sends it without breakpoints.

A successful answer from the model therefore doesn't show that caching worked; the two `usage` fields do.